# Questions from a US developer about Claude API billing addresses

**I am a self-serve Claude API customer in the US. Why does my billing address matter?**

It determines how taxes are calculated on your Claude purchases.

**My company moved and I have a card with the new address. What do I click?**

For self-serve API accounts in usage tiers 1-4, the billing address changes when you update the payment method. Open the Claude Console, navigate to Settings > Billing, and click the pencil icon to the right of your current card number.

**What if my card's address and my primary business location are different, and I want the business location on the account?**

That request goes to Anthropic's Support team, and you must send documentation that verifies your primary business location.

**Which documents does a US customer send?**

US customers use state of incorporation, business license, or tax ID documentation. These are alternatives for verifying where the business is primarily located.

**After Support verifies my address, will a new card overwrite it?**

No. A verified billing address that differs from the payment method address does not update automatically when you change payment methods. Before verification, updating the card with the pencil icon is how a self-serve account in usage tiers 1-4 changes its billing address. After verification, a change of payment method no longer carries a new address over automatically, so do not count on a card update alone if the business moves again.